Three new hires join Lena's legal department on the same Monday: a privacy lawyer, a contracts lawyer and an M&A lawyer. She wants to tell each one what to install and what to type first.

The QUICKSTART.md of Claude for Legal, Anthropic's collection of practice-area plugins in the repository anthropics/claude-for-legal, matches each role to a plugin and a first command. A privacy lawyer or DPO installs `privacy-legal` and starts with `/privacy-legal:use-case-triage`. A commercial or contracts lawyer installs `commercial-legal` and starts with `/commercial-legal:review`. A corporate or M&A lawyer installs `corporate-legal` and starts with `/corporate-legal:diligence-issue-extraction`.

In Claude Code, the contracts hire would install with:

```
/plugin install commercial-legal@claude-for-legal
```

Each hire restarts Claude Code and runs the plugin's `cold-start-interview` setup before the first command.